# Questions and answers: design choices in the slack-gif-creator skill

`slack-gif-creator` is a skill in Anthropic's `anthropics/skills` repository that guides Claude in making animated GIFs for Slack. These answers cover its design guidance.

**A user uploads a picture and writes "make something like this." How should it be treated?**
The skill lists that phrase as a sign that the image is inspiration. It can be loaded with PIL's `Image.open('file.png')` and used only as a reference for colors and style. Requests like "animate this" or "split this into frames" point the other way, toward using the image directly.

**What can be done with a plain circle or star?**
A circle should receive highlights, rings or patterns. For a star, the skill suggests nesting a smaller star inside, adding sparkles, or creating a glow from larger, semi-transparent copies drawn behind it. Circles can likewise be combined with rings.

**How is a background given depth?**
The skill recommends gradients and names the helper `create_gradient_background` for the purpose.

**Which outline color suits a shape?**
Contrast decides it: a dark outline goes on a light shape, and a light outline on a dark shape. The palette should be vibrant and complementary, and the overall composition should be considered.

**How are hearts and snowflakes drawn?**
They count as complex shapes, to be made by combining polygons and ellipses. Their points need careful calculation for symmetry, and details finish them: a heart can carry a highlight curve, and snowflakes have intricate branches.